`instructions` is an optional string inside the `compaction` parameter of a Claude API on-demand compaction request (beta `compact-2026-09-04`). A non-blank value of up to 16,384 characters replaces the API's own summarization prompt entirely; without it, the API's prompt is used. Write it to state what the summary must retain and to tell the model not to call tools.

```json
{
  "compaction": {
    "type": "summarize",
    "instructions": "Summarize this recipe app design conversation. Preserve every entity and field name agreed so far, and the user's latest open request. Do not call tools; respond with the summary text only."
  }
}
```